**Briefing: Why Sourcegraph Built Cody on a Family of Claude Models**

**Subject.** Cody is Sourcegraph's AI coding assistant. Anthropic's case study on the company described how Cody used the Claude 3 model family, made up of Haiku, Sonnet and Opus.

**The decision.** Sourcegraph made Claude the default chat model in Cody. Its Chief Technology Officer and cofounder, Beyang Liu, gave two reasons. He called Claude "fantastic" at turning the context that Sourcegraph provided into accurate answers about a user's private codebase, and equally so at writing code that fits within the context of the user's code.

**The value of several models.** Liu also pointed to range. "The family of models, from Opus to Haiku, provides several great points along the frontier of speed and intelligence that power multiple Cody features," he said. The case study made a related claim about cost. Because the Claude 3 models were optimized for different levels of speed and intelligence, each excelled at different functions in Cody, and Sourcegraph was helped to hold its costs down with no compromise on quality.

**One property in common.** Every Claude 3 model had a 200K context window, which is the amount of input that a model can take into account at once.

**Work in progress at the time.** Sourcegraph intended to make use of that window. It had started an experimental project to bring more sources of context, such as system monitoring metrics, into its integrated development environment, in order to improve the accuracy and relevancy of the code that Cody suggested.